**Review of a draft IT runbook: "Maintaining Claude SSO"**

The draft covers single sign-on (SSO) for Claude Team plans, Enterprise plans and Claude Console organizations. Each quoted line is followed by a review comment.

> "Setup guides exist for Okta and Azure AD only."

The list is too short, and one name is outdated. The WorkOS integration docs have setup guides specific to each Identity Provider (IdP) for Okta SAML, Entra ID SAML (formerly Azure AD), Google SAML, OneLogin SAML, JumpCloud SAML and Duo SAML.

> "Rotating credentials in the IdP needs no action in Claude."

Please reverse this. When the IdP's X.509 signing certificate (SAML) or client secret (OpenID Connect) expires or is rotated, someone must update it in Claude or Console, or SSO will not keep working.

> "All admins go to claude.ai/admin-settings/organization."

That address serves Team and Enterprise plans. Console uses platform.claude.com/settings/identity. On either page, the next step is "Manage SSO" in the **Authentication** section.

> "Upload the new certificate for every connection."

Split this step by connection type. SAML connections are updated by clicking "Edit" in the **Metadata configuration** section and changing the certificate information. OpenID Connect connections have no certificate, so the expired client secret is replaced with the new one issued by the IdP.

> "Save and close the tab."

Add a final check. After saving, click "Test sign-in" on the same page to confirm that the updated credential works.